**What fields come with a skill scan override record?**

*I'm mapping Claude compliance activities into our own schema. What does the record look like when an admin allows a skill despite its security scan?*

In `GET /v1/compliance/activities`, that record is `claude_skill_security_scan_override_updated`. Besides `actor`, its required fields are `action` (`"allowed"`, `"revoked"` or `"unspecified"`), `revocation_reason` (`"admin"`, `"superseded"` or `"unspecified"`), `scan_id` and `skill_version`. The `skill_version` value names the version the decision covers, in the form the security scan reported. Optional fields include `allowed_at`, `allowed_by_user_id`, a `scan` object, `skill_name` and `skill_id`. The name is the one from the skill's SKILL.md. Make your `skill_id` column nullable, because it comes back null whenever the skill could not be looked up. Skills that work as plugins produce `claude_plugin_security_scan_override_updated` instead.